Two different organization IDs are easy to confuse when preparing Amazon S3 storage for Claude's Enterprise Frontier Safeguards (EFS): the AWS Organizations ID and the Anthropic organization ID. The Terraform setup wants the Anthropic one, copied character for character, in `organization_id`; any other value leaves Anthropic unable to use the roles. The bucket's name has to match too. Whatever was entered in the Claude Console, or handed to the company registering the bucket, goes into `bucket_name`, and it must be 3 to 63 characters of lower-case letters, digits and hyphens that start and finish with a letter or digit.